# Code review: matching results to pending messages

This helper, from an app using the TypeScript Agent SDK, decides whether a Claude Code result answers a message the app sent with a given `uuid`:

```typescript
function answers(result: { user_message_uuid?: string }, uuid: string) {
  return result.user_message_uuid === uuid;
}
```

**Merged messages are missed.** A turn started by a regular message (no `isSynthetic: true`) answers that message for the whole run. Claude Code can merge messages sent close together into a single turn, though, and `user_message_uuid` then holds only the last one's `uuid`. The earlier messages would stay pending.

**Search the list instead.** Since Agent SDK v0.3.259, `user_message_uuids` names every message of yours answered in the turn. A regular message picked up while the turn was running is added to the result's list. The list accompanies `user_message_uuid` on the result and on each reply frame that has that field, always includes that value, and is capped at 64 entries.

**Keep a fallback.** A first reply or result with the single field and no list came from an earlier Claude Code version, and the single field is what to compare.

```typescript
type Echo = { user_message_uuid?: string; user_message_uuids?: string[] };

function answers(frame: Echo, uuid: string) {
  return frame.user_message_uuids
    ? frame.user_message_uuids.includes(uuid)
    : frame.user_message_uuid === uuid;
}
```

**The caller waits without a limit.** This app has a `UserPromptSubmit` hook that can block messages. When the hook's output is a block alone and it applies as a message is picked up during a running turn, Claude Code drops that message. Claude never receives it, no later turn retries it, it gets no result, and no result lists its `uuid`. Add a timeout to the wait for any message sent while a turn was running.